Agent memory, one of the kinds of shared context held by Meko, has the largest group of tools on Meko's Claude marketplace listing: eight of the 23 in total. Two of them are get tools, `memory_get_all` and `memory_get_by_id`, and two are delete tools, `memory_delete_by_id` and `memory_delete_all`. The remaining four in the Meko plugin's memory group are `memory_add`, `memory_search`, `memory_update` and `memory_promote`.